**Does plugin-dev's hook guidance stop at tool use, before and after a call? That's all I assumed it handled.**

It goes further than that. The hook-development skill in plugin-dev, Anthropic's toolkit for building Claude Code plugins, covers nine hook events, and PreToolUse and PostToolUse are only two of them. The complete list is:

- PreToolUse
- PostToolUse
- Stop
- SubagentStop
- SessionStart
- SessionEnd
- UserPromptSubmit
- PreCompact
- Notification

The skill treats both prompt-based hooks with LLM decision-making and command hooks for deterministic validation.